The **Usage** page in Claude for Government reports a user's personal limits and nothing at the organization level. For users on a self-managed seat tier (a seat tier is the allowance package an administrator assigns), the organization also draws from a shared credit balance. If that balance runs out, or if the organization reaches a spend cap that its tenant administrator set, the user cannot send new messages, even when nothing on the **Usage** page looks full.